Reviewing Safety Cases falls to the customer's team in the Enterprise Frontier Safeguards (EFS) beta. Those cases are grouped with Safety Notices and with the customer's own Safety Case Responses in a single data category that can be kept in the customer's bucket. No prompt or response is ever placed in that group. EFS labels it Safety Correspondence.